`strict` is ignored in function definitions sent through the Claude API's OpenAI SDK compatibility layer. This holds for `tools[n].function` and for `functions[n]`, the field that OpenAI has deprecated in favor of `tools`. In both, `name`, `description`, and `parameters` are fully supported. For strict schema validation, use structured outputs with the native Claude API.